# How to pin the OpenSSH installation that Claude Desktop uses

Pinning tells Claude Desktop exactly which `ssh` program to run for SSH remote sessions. It requires Claude Desktop 1.46388.1 or later.

1. **Pick the program and note its absolute path.** The `sshClientPath` key takes the absolute path of the `ssh` program. For Windows devices, first check which clients you can name there.

2. **Look at the tools beside it.** Claude Desktop takes `ssh-keygen` and `ssh-add` from the pinned program's directory when they exist in it. If they are absent, `ssh-keygen` comes from the user's `PATH`, and `ssh-add` comes from the operating system's own OpenSSH or, failing that, the `PATH`.

3. **Confirm that the program is present on every device.** If the pinned program is missing, SSH connections fail. On macOS and Linux they also fail when the program can't be run. Claude Desktop never substitutes a different `ssh` program. Windows has one exception: if the program exists but can't be started, the SSH client built into Claude Desktop can still make the connection.

4. **Set the key in every place where you manage settings.** A bootstrap server or the Enterprise Admin Console that omits `sshClientPath` cancels the value that came from device management, so deploying it through device management alone may not be enough.

5. **Keep paths per platform.** If a bootstrap server supplies the value, have it return each platform's path only to devices of that platform. A Mac that receives a path to a program it doesn't have loses its SSH connections.